Five components must appear in any science lesson that Claude differentiates into tiers: a sensemaking conflict prompt, misconception notes for each level, language for flexible grouping, an anchor activity for early finishers, and a formative check. They are embedded inline within the lesson plan, and none is optional. The requirement comes from rule R5 of the science reference in Anthropic's `k12-lesson-differentiation` skill, published in the anthropics/k12-teacher-skills repository.